**Q: My team is about to try Claude Cowork. I recall Travis Bryant saying to start by scheduling prep, and that Anthropic has a plugin with call prep already in it. Is that accurate?**

Yes on both counts. The first recommendation from Bryant, Anthropic's Head of US Mid-Market GTM (go-to-market), is to put prep on a schedule, because scheduled tasks run themselves. He also advises encoding the team's required format into the skill. His own forecast lands in the exact layout his leadership reads, so his Monday time goes to commentary instead of formatting. As a starting point he names Anthropic's Sales plugin, which ships with baseline skills, including call prep. Those skills are meant to be customized to match how a team actually works.